Zoom RTMS, the real-time media pattern for bots, has very low latency and meeting-specific scope but high setup complexity, according to the "Retrieve Meeting Details and Subscribe to Events" guide in the partner-built Zoom plugin for Claude. It is best for AI transcription and recording bots. The chain is `zoom-rest-api` → `rtms`: get the meeting, wait for the webhook, then connect to RTMS. The guide's example waits for `meeting.rtms_started`:

```javascript
  if (event === 'meeting.rtms_started') {
    const { rtmsSessionID, meetingUUID } = payload.object;
    
    // Step 3: Connect to RTMS
    connectToRTMS(rtmsSessionID, meetingUUID);
  }
```